"How do I judge an app that shows up for the first time?" asks Priyanka, who operates an MCP server for a recipe database. Until now she has emailed each new app's developer before letting it in.

Client ID Metadata Documents give her server something to evaluate without that exchange. In this mechanism, a client's ID is an HTTPS URL pointing to a JSON document that describes the client. The Model Context Protocol proposal SEP-991, created 2025-07-07, says servers can trust clients they have never seen before on three grounds: the HTTPS domain hosting the metadata, the metadata content itself, and domain reputation and security policies.

If a request arrives with `client_id=https://app.example.com/oauth/metadata.json`, her authorization server can consider the domain `app.example.com`, read the fetched document, and apply its policies. SEP-991 records the design as accepted, while the current MCP specification sets the binding requirements.